**Is it safe to stop scraping JSON out of replies?**

A ski rental shop runs its booking chat on `claude-sonnet-5-5` through Microsoft Foundry. To check boot stock, the developer asks Claude to print a small JSON blob and fishes it out of the reply. She assumed that proper function calling was still experimental outside Anthropic's own API.

Tool definitions fit this job. A tool definition gives Claude a name, a description and a JSON Schema for a function such as the stock check. Defining tools, which covers specifying schemas, writing descriptions and controlling when Claude calls tools, is a stable feature on Microsoft Foundry. It is also stable on the Claude API, Amazon Bedrock (including bedrock-runtime), Claude Platform on AWS, and Claude Models on Google Cloud, both Anthropic managed and Google managed. With the Messages API, she lists the stock check in the request's top-level `tools` parameter and returns each lookup's outcome as a `tool_result` block.